Workflows that someone has already saved as skills in Claude's desktop or web app carry over to spreadsheets and slides out of the box. It makes no difference whether a skill belongs to one person or to the whole organization. According to Anthropic, all such existing skills function the same way Model Context Protocol (MCP) connectors do when used inside Claude for Excel and Claude for PowerPoint.